**What should happen if the same Agent Skill gets activated twice in one conversation? Say the model loaded it earlier and then the user invokes it by slash command.**

You can skip the second injection. Consider having your harness track which skills have been activated during the current session. When either the model or the user tries to load a skill whose content is already in context, the harness doesn't need to insert it again.

This deduplication keeps identical instructions from showing up several times in the conversation. It's a suggested practice for agents that support Agent Skills, and it covers both activation routes, model-driven and user-explicit.